**Q: We have an in-house data schema and don't use Allotrope at all. I take it Claude's Instrument Data to Allotrope skill is useless to us?**

That conclusion is mistaken. Out of the box, the skill (`instrument-data-to-allotrope`) converts raw laboratory instrument files into Allotrope Simple Model (ASM) JSON or flattened 2D CSVs, but the Allotrope standard isn't a fixed requirement. You can customize the skill so that it uses your own specific data schema, or your own file output format, in place of Allotrope. A team with an internal schema like yours can treat the skill as a starting point and adapt it to the structure that your systems already use.